**Can I lump `failed` and `max_iterations_reached` into one "didn't pass" bucket?**

Both leave my Claude Managed Agents session idle, so one retry path seems enough.

**Answer:** Keep them apart, because they describe different situations. Both are `result` values on `span.outcome_evaluation_end` in Managed Agents (beta), and both lead to `idle`.

After `max_iterations_reached`, the agent has used up its iterations. One final acknowledgment turn follows before the session goes idle, and no further evaluation runs.

`failed` is returned when the rubric, the criteria that the grader scores, does not apply to the deliverables. A description and rubric that contradict each other is one example. In that case, compare the two texts in your `user.define_outcome` event before trying again.